A game studio's tools programmer is matching a list of expected file names against what an agent has stored. One expected entry, `/projects/foo/Notes.md`, seems to be missing, although the listing shows `/projects/foo/notes.md`.

These are different paths. In the `anthropic_beta_bedrock_memories` data source of the Anthropic Terraform provider, `path` is a memory's hierarchical path within its store, and paths are case-sensitive. A capital letter is enough to break the match.

Three more rules apply to the field. A path always starts with `/`, so an expected name written as `projects/foo/notes.md` won't equal any listed path either. A path is unique within a store, so an exact match points to one memory there. Its length is at most 1,024 bytes. The programmer corrects the capital letter in his list and compares paths exactly.